**Q: `handle_user_query` in the Claude + MongoDB cookbook just returns the answer string, right?**

It returns two values. In the Python tutorial "How to build a RAG system using Claude and MongoDB" from the Claude Cookbook (March 6, 2024), `handle_user_query(query, collection)` ends like this:

```python
response_text = "".join(block.text for block in response.content if block.type == "text")
return response_text, search_result
```

The first value is the answer from `claude-opus-5-5`, made by joining the text blocks of the API response. The second is `search_result`, a string of details compiled from the articles that the MongoDB vector search retrieved and that were sent to Claude as context. Unpack both, and you can print the answer next to the sources it drew on:

```python
response, source_information = handle_user_query(query, collection)
```